**Q: In Claude Managed Agents, one session needs more careful work than the agent's usual jobs. Do I have to edit the agent itself?**

Editing the agent is one route, but a session can carry its own setting. Managed Agents reads an effort level from two places: the `effort` field on the agent's model object, and a session's model override. For a single demanding session, put the level in that session's model override.

Effort is the control for how many tokens Claude spends on its responses, and in Managed Agents it is always on. When neither place has a value, a default level applies. Don't assume it equals what the same model uses through the Messages API, because for some models the Managed Agents default is different.